**Once Claude is fine-tuned for legal summaries, am I done?**

*I'm scoping this project as a single training run. Anything wrong with that plan?*

Plan for more than one round, because fine-tuning Claude is not a one-time process. Fine-tuning retrains the model on a curated dataset of legal documents and corrected summaries, and that dataset can keep growing. As Claude goes on generating summaries, you can add new examples wherever it has underperformed and refine its capabilities further. Repeating this creates a continuous feedback loop, which over time yields a model highly specialized for your legal summarization tasks. Iterative improvement is the fourth step of the workflow, following error identification, dataset curation and retraining. Claude fine-tuning is currently limited to Amazon Bedrock.